The `if` filter on a Claude Code hook handler, which selects tool calls by name and arguments, examines each subcommand of a Bash command rather than just its first word. Commands nested inside `$()` or backticks count too. With the pattern `Bash(git *)`, the results are:

- `git push` runs the hook, because the command name matches.
- `npm test && git push` runs the hook, because its `git push` subcommand matches.
- `echo $(git log)` runs the hook, because the nested `git log` matches.
- `echo $(date)` does not run the hook, because no subcommand matches `git *`.